**Q: The Claude Console talks about a "storage destination" while the Admin API returns an "External Storage". Are those two separate things I need to create?**

They're one thing with two names. In customer-owned storage, part of Enterprise Frontier Safeguards (beta), both terms mean Anthropic's record of your bucket. The Admin API says External Storage, and the Claude Console says storage destination.

The record isn't the bucket. When you register a Google Cloud Storage bucket, Anthropic creates this record and nothing at all in Google Cloud. Registering tells Anthropic which bucket you plan to use, so that the Console can fill in your Terraform commands. The real bucket appears later, when you apply the Terraform file that you download from the Console.